**`MCP_TIMEOUT`, `--mcp-config` and the local MCP server startup limit in Claude Code**

`MCP_TIMEOUT` and `--mcp-config` are the two exceptions to a startup change in Claude Code 2.1.359 (January 5, 2027). That release gave slow local MCP (Model Context Protocol) servers 60 seconds to connect, up from 30. The longer window does not apply if you set `MCP_TIMEOUT`, or if you pass `--mcp-config` in `-p` and SDK runs.